For a team channel at a wedding-planning platform, a developer is wiring up a notice such as "Dana accepted a risk on a Claude security control." The plan was to ask admins to type their names into a form afterward.

No form is needed. In the Compliance API Activity Feed, each Security posture attestation activity that a person caused records their user ID, their email address at the time, and the request's IP address and user agent. An attestation is a person's recorded statement of how a Claude Enterprise organization stands on a control. Any key that covers the organization and holds `read:compliance_activities` or `read:org_audit` can read these values.

They are personal data, and any copies that the integration stores outlive the person's membership. Tell the people who attest before collecting them.